Logging why a streamed Claude response was declined means capturing one event near the end of the Messages API stream, just before `message_stop`. A Python handler that has parsed that event's JSON into `data` can read the reason like this:

```python
delta = data["delta"]
if delta["stop_reason"] == "refusal":
    category = delta["stop_details"]["category"]
    explanation = delta["stop_details"]["explanation"]
```

Both values may turn out to be `null`, so the log and the user interface should tolerate empty ones. The object that holds them is `stop_details`, and the event that brings it is `message_delta`.